Skills in the Claude apps (claude.ai and the Claude desktop app) are directories of instructions, scripts, and resources that Claude loads for specific tasks, and they come from several sources. Anthropic skills are pre-built for creating Excel, Word, PowerPoint, and PDF documents. Partner skills come from Anthropic's partners and work with their MCP connectors. Organization-provisioned skills are deployed organization-wide by an Owner on a Team or Enterprise plan. Custom skills are the ones you create for your own specialized workflows.